**`tool_result` blocks first, then the user's text**

`tool_result` blocks return tool output to Claude inside a user message, and that same message can carry what the end user typed while Claude was working. Add it as a text block after the last `tool_result`, before the message is sent to the Claude API. Two cases forbid this: the turn also called a server tool that has no result yet, or it used programmatic tool calling. In either case the message must contain `tool_result` blocks and nothing else, and the text waits for the next user message.